A rightsholder who wants to report that someone using Claude is infringing their copyright does not have to post a letter, although mailing the notice to Anthropic's Legal / Copyright Agent is one accepted method. The alternative is a form. Its link appears in the Anthropic Privacy Center (privacy.claude.com), in the article on reporting a user's copyright infringement. Form and mail are the two ways Anthropic offers for submitting such a notice.